**Where Claude models are documented in detail**

The Claude Platform documentation has a page titled Model cards, at https://platform.claude.com/docs/en/resources/overview. It is an index: each entry links to a document from Anthropic that describes one Claude model or a group of models in detail. The entries run from the Claude 2 models up to Claude Opus 5.6 and Claude Sonnet 5.6.

Two titles are in use. Most of the documents are called "System Card". The documents for the Claude 2 and Claude 3 families are called "Model Card" instead. The Claude 2 Model Card is at https://www.anthropic.com/claude-2-model-card, and the Claude 3 Model Card, which also contains the 3.5 addendum, is at https://www.anthropic.com/claude-3-model-card.

The number of models per document varies. Some cards cover a whole family: the Claude 4 System Card (https://www.anthropic.com/claude-4-system-card) documents the Claude 4 models in one place. Other cards cover a named pair. Claude Opus 5.6 and Claude Sonnet 5.6, for example, appear together in the Claude Opus 5.6 and Sonnet 5.6 System Card at https://www.anthropic.com/document/claude-opus-5-6-sonnet-5-6-system-card.

A developer who wants background on Claude Sonnet 5.6 therefore opens the same document as a colleague who is studying Claude Opus 5.6, while someone researching Claude 2 looks for a title that ends in "Model Card".